**`PutUseCaseForModelAccess`**

`PutUseCaseForModelAccess` is the Amazon Bedrock API that submits the use case form, the form required before an account first invokes an Anthropic model (for example through Claude Code). If you use AWS Organizations, you can call it once from the management account, and the approval extends to child accounts automatically. The call requires the `bedrock:PutUseCaseForModelAccess` IAM permission.